Pulling activity feed events, chat data, and file content out of Claude by program, across every Claude deployment an organization runs, is the job of the Compliance API. Access is open to organizations on the Enterprise plan and to Claude Platform customers in Claude chats. Setup instructions, endpoints, and reference material, including how to create the access keys needed to start pulling data, are published on Claude Platform Docs.